After changing an effort level or a prompt, a developer using adaptive thinking on the Claude API needs evidence of whether Claude now reasons more or less. Adaptive thinking lets Claude choose its amount of reasoning for each request, so the effect is best observed over a sample of real traffic. The number to record from each response sits in the `usage` object, under `output_tokens_details`, and is named `thinking_tokens`:

```json
{"usage": {"output_tokens": 505, "output_tokens_details": {"thinking_tokens": 163}}}
```

Here it shows that Claude spent 163 tokens thinking.